**`injection_location` and `networking`: the recommended pair**

`injection_location` (`injectionLocation` in Java and PHP, `InjectionLocation` in C# and Go) and `networking` are the two settings to tighten on every environment variable credential in a Claude Managed Agents (beta) vault. Set the first to headers only:

```json
{"header": true, "body": false}
```

Set the second to `limited`, with the exact hosts the key is for. Check beforehand that the service reads the key from a header. One that expects it in the body receives the placeholder and rejects the request. Self-hosted sandboxes lack these credentials.